Checking that a skill in a Claude Code plugin actually loads calls for a local install of the plugin, followed by questions that ought to trigger the skill and a check that it loaded correctly. Anthropic's plugin-dev plugin, in its skill-development skill, gives the command for that local install, which points the `--plugin-dir` option at the plugin's path:

```bash
cc --plugin-dir /path/to/plugin
```